**Q: My IDE offers both `client.messages.create` and `client.messages.with_raw_response.create` in the Anthropic Python SDK. Aren't these two names for the same thing?**

They take the same request but hand back different objects. `client.messages.create(...)` returns the parsed `Message`, which holds Claude's reply. `client.messages.with_raw_response.create(...)` returns a raw response, a wrapper around the HTTP reply whose headers and other metadata you can read.

```python
message = client.messages.create(...)                # parsed Message
raw = client.messages.with_raw_response.create(...)  # raw response
print(raw.headers.get("request-id"))
```

Choose by what the calling code needs. If it only uses the reply, the plain form is enough. If it needs HTTP headers or other response metadata, use the `.with_raw_response` form, and call `raw.parse()` when you also want the `Message`.